# Where to Look: Matching Questions to the `/competitive-analysis` Framework

The `/competitive-analysis` slash command belongs to the research-agent demo in Anthropic's anthropics/claude-agent-sdk-demos repository. It organizes its study of a company or product under numbered headings, and this guide maps common questions to four of them.

**If the question is about who the company is,** turn to Company/Product Overview, the first part. It answers "What do they do?" and states the core value proposition. The same part identifies the target market and customer segments, and it records company size, funding and key milestones.

**When the question concerns standing among rivals,** Market Position, the third part, applies. Here the command asks for estimates of market share and a list of key competitors. It also asks for competitive advantages, which it calls moats, and for weaknesses and vulnerabilities.

**For questions about what has changed lately,** use Recent Developments, the fourth part. Product launches are included for the last 12 months. Partnerships and acquisitions, changes in leadership, and funding rounds belong here as well.

**A question about where the company is heading** goes to Strategic Direction, the fifth and final part. It draws on the roadmap the company has stated publicly, on predictions from analysts, and on the growth trajectory.

Some sample questions show the mapping:

- "Which customer segments does it target?" belongs to Company/Product Overview.
- "Who are its main competitors, and where is it vulnerable?" belongs to Market Position.
- "Has it acquired anyone or changed its leadership?" belongs to Recent Developments.
- "What do analysts predict for it?" belongs to Strategic Direction.